**Finding long conversations when the API does not label them**

Because Claude API requests carry no identifier that ties them into a conversation, conversation length cannot be counted directly in aggregate usage. Anthropic worked around this in its August 2026 cache-read figures by examining each organization's daily traffic. A day qualified if it included at least 10 requests bearing tool definitions and tool results, if the prompts averaged no fewer than 9 earlier tool calls, and if prompt caching was in use. An organization-day that passed all of these checks was counted as an agent loop.